A platform architect must estimate the work of letting her company's in-house MCP gateway carry packaged agent instructions. She needs an exact count of what is new on the wire before she assigns engineers.

The relevant proposal is SEP-2640, the MCP Skills Extension (created 2026-04-23), which serves Agent Skills, directories with a `SKILL.md`, through MCP's existing Resources primitive. It introduces three protocol methods:

- `skills/list` enumerates the skills a server serves.
- `skills/get` returns one skill's entry by URI.
- `resources/directory/read` lists the direct children of a directory resource and is optional.

The extension adds no other methods, no other message types and no other schema changes. File content travels over the existing `resources/read`. SEP-2640 has Final status and records the design as accepted, so she should confirm her estimate against the current MCP specification and its changelog, which hold the authoritative requirements.